**Reading the customer-managed key rule after a policy update**

A Workspace Policy can leave customer-managed keys up to the Workspace, demand a key of any kind from Workspaces that retain inference data, or restrict those Workspaces to a listed key or a key bound to their user profile. The Claude Compliance API labels these three rules `optional`, `required_any` and `required_specific`. The label is the `type` of the `external_key` field on an `org_workspace_policy_updated` activity from `GET /v1/compliance/activities`. It shows the rule in force once the update is made and appears only for organizations enabled for it.

```json
{
  "type": "org_workspace_policy_updated",
  "external_key": { "type": "required_any" }
}
```